Jun maintains an open-source parser and wants to try a different model on one stubborn bug, for today's session only. He also wants to adjust the effort level while he is choosing.

Claude Code's model picker has keys for both, defined in the `ModelPicker` keybinding context. Left runs `modelPicker:decreaseEffort` and lowers the effort level. Right runs `modelPicker:increaseEffort` and raises it. Pressing `s` runs `modelPicker:thisSessionOnly`, which applies the highlighted model to this session only.

Since Jun prefers letter keys to arrows, he runs `/keybindings` and adds a block to `~/.claude/keybindings.json`:

```json
{
  "bindings": [
    {
      "context": "ModelPicker",
      "bindings": {
        "h": "modelPicker:decreaseEffort",
        "l": "modelPicker:increaseEffort"
      }
    }
  ]
}
```

Claude Code detects the edit and applies it without a restart.